Querying chat first, waiting for the answer, and only then turning to email is the pattern Claude is told to avoid when several tools are connected. Multiple sources are always to be searched in parallel and never one after another. That requirement is written in the Notes of the search skill, a component of the enterprise-search plugin that Anthropic publishes in the GitHub repository anthropics/knowledge-work-plugins.